An IT manager at a regional bank is evaluating a code review tool for his developers. He has two questions before the trial: which AI does the reviewing, and will his people have to leave the tools they already use all day?

For CodeRabbit, a code review platform in the Claude Marketplace, both answers are in its listing. Claude powers two parts of the product, its context engine and its review harness. It works directly inside four places: the team's Git environment, the IDE (the editor in which developers write code), Slack and ticketing tools. The work is also grounded in the team's own codebase and team conventions, so the manager's developers would be working with a tool that draws on their repository and their agreed ways of writing code.